Two nonprofit colleagues, a program director and a grant writer, typed the same question into their organization's "Ask Your Org" project: "What were the key decisions from last week's leadership meetings?" The director's answer cited meeting notes that never appeared in the writer's, and the writer suspected a bug.

The difference is expected. "Ask Your Org" is Claude's enterprise search on Team and Enterprise plans, and its results are permission-aware. Members of one organization do not all see the same results, because each person sees only data that they are allowed to access in each connected system. Every user authenticates to the connected tools with their own credentials. If the writer cannot open those notes in SharePoint or Google Drive, Claude won't return them to him either, so access in the original system is what he needs to check.